While documenting internal tooling for a freight-quote calculator, a developer writes that API keys can't change member roles in the company's Claude Console organization. Nobody on the team ever relaxed that rule, so the statement seems safe. Then a forgotten script holding only an API key changes a role successfully.

The default does block every type of API key from Admin API sensitive actions, including role changes. However, Anthropic turned on **Allow API keys to perform sensitive actions** in some organizations to keep existing scripts working, so the team's memory of never touching it proves nothing.

The developer should open the Claude Console's Security page at https://platform.claude.com/settings/security and look at the setting. As long as it is on, a leaked key can perform sensitive actions too. After scripts like this one move to access tokens with the `org:admin` scope and nothing depends on the setting, it should be turned off.